Your next step toward self-hosted Claude Managed Agents depends on one question: does a Claude Console organization that you belong to have access already? If it does, sign in to the Claude Console and switch over to that organization. If none of your organizations has it, send a request to your Anthropic account team, because the self-hosted offering is provided on request.